`platform.claude.com/settings/webhooks?workspace=default` opens the Webhooks page of the Claude Console, where endpoints for Claude Managed Agents (beta) webhooks are created. Choose a workspace in the workspace picker, because an endpoint belongs to exactly one workspace. The URL you supply must use HTTPS on port 443 and have a publicly resolvable hostname. You also pick event types, which are `data.type` values such as `session.status_idled`. The endpoint receives those types and no others.